The morning after an upgrade to Claude Desktop 18.19841.0, a paralegal can't reach the firm's inference provider. Chloe, the IT lead, finds a retired proxy address in his local settings.

The firm's profile sets only app-behavior keys (update, restart, proxy and similar settings), here just `configRecheckIntervalMinutes`. From 18.19841.0, a local value applies when the profile sets neither that key nor a key that makes Claude Desktop take it from the profile alone. The old local `egressProxyUrl` therefore took effect, and a proxy that no longer works stops Claude Desktop from reaching the inference provider. Chloe fixes it by removing `egressProxyUrl` from the local configuration, or by setting the proxy in the profile.

The same rule covers `disableAutoUpdates`: unless the profile sets it or a key that pulls it in, such as `releaseChannel`, a user can turn off updates locally.